Aiko, an operations coordinator, is about to delete a chat, and inside it is a shipment tracker that Claude built for her. She had thought of taking screenshots. The tracker is a live artifact, and Claude Desktop on third-party (3P) deletes live artifacts, designs, and slide decks along with the chat they were made in.

The app can save a copy as a PDF. Aiko opens the live artifact, clicks **⋯**, selects **Export**, and clicks **PDF**. In versions before Claude Desktop 20.3155.0, she clicks **⋯** and then **Download as PDF**. The PDF captures the page as it looks at that moment and isn't interactive.

For a design or slide deck, she exports it to a file instead. She opens each saved copy to check it before deleting the chat.